A solo developer named Tomás has spent a week drawing a flowchart for a Claude API assistant that helps a small events company. Each new request adds another branch, and the chart still misses cases he did not foresee.

What Tomás needs is an agent. Building an agent on Claude means supplying two things: a goal and a set of tools that Claude can call. Tomás stops defining a rigid sequence of steps. Claude plans how to use the tools and figures out how to combine them to reach the objective. His effort moves from mapping every path to stating the goal and choosing the tools.

The approach is meant for tasks whose steps are uncertain. Where Tomás does know the exact steps, a structured workflow with a fixed sequence remains the better design.